To make a marina's berth-notice writer feel like a shell script, its developer put two header lines above the code that calls Claude through the Anthropic C# SDK:

```csharp
#!/usr/bin/env dotnet
#:package Anthropic@*
```

The project, which has its own `.csproj`, stopped building. Both lines are syntax for .NET file-based apps. In a `Program.cs` compiled through an existing `.csproj`, the shebang and the package directive fail with `CS1024: Preprocessor directive expected`.

The repair is to delete them and let the file be a plain body of `using` statements followed by top-level statements:

```csharp
using System;
using Anthropic;
using Anthropic.Models.Messages;

AnthropicClient client = new();
```

Nothing is lost by removing the directive, since `dotnet add package Anthropic` is what supplies the package reference in a standard project. After that, `dotnet run` executes the program.